A customer support agent hears that his company is looking at AI automation and worries that his job will disappear. One company's experience appears in Anthropic's customer story about Tidio, an e-commerce customer service platform. Tidio's own support team reached a 71% automation rate across all channels with Claude-powered automation. Asked to describe the effect on staff, the relevant statement comes from Tidio CTO Marcin Gwizdała: "We didn't reduce our workforce. Our support agents now have more ambitious tasks than answering for the 341st time why someone cannot log in." By his account, the repetitive login questions moved to automation while Tidio's human agents stayed on and took up more demanding work. The statement describes Tidio's own team.